**Q: I've seen a 90.2% figure quoted for multi-agent systems. Does that mean they beat single agents by that margin on any task?**

It doesn't apply to any task. The number comes from internal Anthropic research, cited in Anthropic's guide to building effective AI agents, and it carries a condition. Multi-agent systems, which coordinate several specialized agents, outperformed single-agent systems by 90.2% on complex tasks that require pursuing multiple independent directions simultaneously. The guide doesn't extend that result to tasks in general. It separately warns that multi-agent architectures consume tokens rapidly and that simple queries shouldn't trigger expensive multi-agent workflows.